**What comes back if I drop `group_by` from a project cost request entirely, and is that useful for anything?**

You get one row totaling the whole date range, which is how you check a grouped report. In Python:

```python
import anthropic

client = anthropic.Anthropic()

rows = client.beta.organization.analytics.cost.list(
    starting_at="2026-11-01T00:00:00Z",
    ending_at="2026-12-01T00:00:00Z",
    limit=1000,
)

for row in rows:
    print(row.cost.amount)
```

Compare that figure with the Usage and Cost Analytics API report grouped by `claude_project_id` and `tags.claude_project[cost_code]` for the same dates. Add up `amount` over every row of every page; the sum should equal the total, apart from rounding in the last few decimal places. Amounts are decimal strings in cents. Grouping by project and project tag is in beta for Claude Enterprise organizations with access to project tags.